**Microsoft Foundry: Messages API URL**

Microsoft Foundry serves the beta Create a Message endpoint of the Messages API at an address built from the Foundry resource name:

```
https://$ANTHROPIC_FOUNDRY_RESOURCE.services.ai.azure.com/anthropic/v1/messages
```

The shell variable `$ANTHROPIC_FOUNDRY_RESOURCE` holds that name and forms the first part of the hostname, ahead of `services.ai.azure.com`. The path is `/anthropic/v1/messages`, which adds an `/anthropic` segment to the direct Claude API's `/v1/messages`.